**My understanding is that syncing a Zoom Virtual Agent knowledge base involves two endpoints, one to request the sync and one to fetch it by ID. Have I got that right?**

You have. The Knowledge Management tag of the Zoom Virtual Agent API includes two sync operations. A POST to the knowledge base's sync path creates a sync request, under the operation ID `CreateSyncRequest`. A GET to the same path with a `{syncId}` appended gets a sync, under the operation ID `GetSync`.

```
POST /km/kbs/{kbId}/sync            CreateSyncRequest
GET  /km/kbs/{kbId}/sync/{syncId}   GetSync
```

Both appear in the Virtual Agent reference of the Zoom plugin for Claude, a partner-built plugin in the anthropics/knowledge-work-plugins repository.